Anthropic's Stairwell case study contrasts Claude with other AI models in the cybersecurity company's work. It says the other models required complex prompting, along with detailed guidance about data structure and the specific fields to extract, while Claude delivered better results with simple instructions. Ben Smith, Stairwell's VP of Engineering, said: "The best prompt for Claude was 'Can you summarize this for me?'"